# Per-directory CLAUDE.md or a path-scoped rule: a decision guide for Claude Code

Claude Code gives you two ways to aim instructions at one part of a repository. One is a `CLAUDE.md` file placed inside a directory. The other is a path-scoped rule, a file under `.claude/rules/` whose `paths:` glob names the files it applies to. Both narrow instructions to a portion of the tree, and what separates them is location and load timing.

**Choose a per-directory `CLAUDE.md` when directory owners maintain their own conventions.** The file sits next to the code it describes, so the instructions are versioned along with that code. Claude Code reads it at launch if you start Claude from that directory. Otherwise it loads on demand during the session.

**Choose a path-scoped rule when you want every convention in one place, or when one rule covers many scattered paths.** Rules live in the central `.claude/` folder at the repository root. They load on demand, for example when Claude uses the Read, Write, or Edit tool on a file that matches the rule's `paths:` glob.

In a monorepo where the team behind `packages/api/` writes its own database conventions, `packages/api/CLAUDE.md` is the fit. A convention that governs similar files spread over a dozen packages fits a single rule.

**Exclude the files you never need.** A session started at the repository root can load any subdirectory's CLAUDE.md on demand. The `claudeMdExcludes` setting skips chosen files by path or glob pattern so that they never load. It is intended for directories you never work in: other teams' packages, legacy code, or vendored subtrees.